**`/healthz` on on-demand self-hosted runners**

`/healthz` does not answer while an on-demand Claude Code self-hosted runner is still trying to register. Claude Code 2.1.345 (December 10, 2026) changed on-demand runners so that they kept trying to register. Because the page stays silent in the meantime, a liveness probe should be given two minutes or more.